**Connections in the Linear GraphQL API**

A connection is the form that every list field takes in the Linear GraphQL API, as the linear-api skill's reference in anthropics/claude-tag-plugins describes it. It accepts `first`/`after` (or `last`/`before`), `orderBy` and `filter`, and returns `nodes` along with `pageInfo { hasNextPage endCursor }`. The `issues` connection also has an `includeArchived` argument, and its page size, `first`, is capped at 250.

```graphql
issues(
  first: 50              # page size, max 250
  after: "cursor"        # from pageInfo.endCursor
  orderBy: updatedAt     # createdAt | updatedAt
  filter: { ... }
  includeArchived: false
) { nodes { ... } pageInfo { hasNextPage endCursor } }
```